**Code review: tool configuration for a research lead and its worker**

*Claude Managed Agents (beta), Python SDK. A lead on `claude-opus-5-6` delegates reading to a worker on `claude-haiku-5-5` in a multiagent session.*

The submitted change gave both agents the same `tools` value:

```python
tools=[{"type": "agent_toolset_20260401",
        "default_config": {"permission_policy": {"type": "auto"}},
        "configs": [{"name": n, "enabled": True} for n in ("web_fetch", "web_search")]}]
```

**Lead: approved.** This is the right shape for a lead that checks sources itself. It explicitly enables `web_fetch` and `web_search` in its own `configs` and sets `default_config` to `{"permission_policy": {"type": "auto"}}`. Each agent's tools come from its own configuration, so web tools on the worker do not stand in for web tools on the lead. The lead owns verification and the final synthesis, and it needs to open the URLs that workers cite.

**Worker: change requested.** The worker is meant to be read-only, which calls for an allowlist. Disable all tools by default and enable five by name:

```python
tools=[{
    "type": "agent_toolset_20260401",
    "default_config": {"enabled": False, "permission_policy": {"type": "auto"}},
    "configs": [{"name": n, "enabled": True} for n in ("read", "glob", "grep", "web_fetch", "web_search")],
}]
```

The `"enabled": False` default is the piece missing from the submission.

**Worker prompt: tighten.** Keep the `system` text to three instructions. The worker should answer exactly the question it receives, search and read as much as that requires, and report concise findings with a source URL or file path behind each claim. Those references are what the lead follows when it verifies.

**Lead prompt: add a limit on copies.** If `{"type": "self"}` is on the roster, the lead can spawn copies of itself. State that it should do so only for a sub-analysis demanding its full capability, so that routine reading stays with the worker.